At a market research agency, the survey-export tool on one MCP server takes many minutes to finish, while every other connector answers quickly. The administrator's workaround was to lengthen the time allowed for tool calls in general, which she would rather not do for the sake of one slow server.

Claude Desktop v4.29.0 (2026-10-27) gave third-party (3P) deployments a per-server limit. It added `toolTimeoutSec` to local and remote `managedMcpServers` entries, the MCP servers that an administrator configures for staff. The value is the number of seconds a tool call to that one server may run, and it can range from 5 to 3,600. For that server it takes the place of `mcpToolTimeoutSec`.

She can set `toolTimeoutSec` to 1200 on the survey-export entry, which allows 20 minutes per call, and put `mcpToolTimeoutSec` back to its earlier value.